Many problems with the Zoom Meeting SDK on Android come down to a version mismatch or a parameter mismatch, and for that reason troubleshooting calls for collecting logs along with the specific error code. Both the claim and the advice come from the practical guidance in "Meeting SDK (Android) Pointers", the Android reference in the Zoom plugin for Claude, found under `partner-built/zoom-plugin` in Anthropic's knowledge-work-plugins repository.